Compiling tools from source is a habit for the engineer behind a chess-analysis site, who keeps a Go toolchain on his workstation. He would like a terminal client for the Claude API installed the same way as his other utilities.

Anthropic's `ant` CLI supports a source build, provided that the toolchain is Go 1.26.11 or later. He checks that his Go version meets the minimum and then runs:

```bash
go install github.com/anthropics/anthropic-cli/v2/cmd/ant@latest
```

One step remains before the shell can find the program. `go install` places the binary in `$(go env GOPATH)/bin`, so that directory has to be on `PATH`, the list of directories the shell searches for commands. If it isn't there already, this line adds it:

```bash
export PATH="$PATH:$(go env GOPATH)/bin"
```

Running `ant --version` afterward checks the installation.